A training lead wants to send an onboarding deck to 60 people at a sister company. Both firms have Claude Enterprise organizations under one parent organization, and she plans to withdraw the deck when a new version is ready.

Inviting colleagues from another organization under the same parent (beta, Enterprise plans, allowed by the setting **Email invitations within your parent organization**) fits, with two limits. First, apart from how the invitation is sent and accepted, these colleagues count as people invited from outside her organization, including toward the limit of 50 people per artifact. Her list of 60 is too long for one artifact.

Second, at any access level, even Viewer, they can duplicate most artifacts into their own organization. Removing someone's access doesn't remove that copy, so duplicates of the old deck would remain.